An escape-room franchise keeps its hint-writing rules for Claude in a repository, three folders deep, next to a script that ranks hint difficulty. The developer is about to zip the whole repository and upload it.

These files make a custom Agent Skill on the Claude API: a directory containing `SKILL.md` (with `name` and `description` YAML frontmatter) and any supporting scripts or resources. Two layouts are accepted. `SKILL.md` sits either at the root of the upload or at the top of a single enclosing folder. A file buried three levels down fits neither, so the archive should be built from the Skill's own folder.

A command of this form, shown for a folder called `financial_skill/` with `SKILL.md` directly inside it, produces the enclosing-folder layout:

```bash
zip -r financial_skill.zip financial_skill/
```

The escape-room developer runs the same command from the parent of the hint folder, using that folder's name.